"AI agents in the Enterprise: Leadership lessons and demos from Box and Anthropic" is a webinar that Anthropic and Box presented as a technical deep dive into AI agents. It is available on demand on claude.com. The session paired two kinds of content: practical leadership lessons on how to build and scale sophisticated AI agents, and hands-on demos. Its featured speakers were Michael Gerstenhaber, Head of Product Management at Anthropic; Barry Zhang, Member of Technical Staff at Anthropic; and Ben Kus, CTO at Box.